A user with a provisioned Cardputer-Adv might say "add an app", "push to the cardputer", "tail the device" or "run on the device", or might continue working after the `/maker-setup` onboarding command. Behind those requests are four tasks: creating a new app, sending one modified `.py` file with no re-flash, following serial log output, and executing a single REPL command. In Anthropic's cwc-makers plugin, those phrases and that follow-up work are the listed triggers of the `cardputer-buddy` skill.